Two tickets sit on the board at a wine importer. One swaps out the certificate authority (CA) behind Claude's link to the inventory server, and it is half done. The other moves that link to a different way of issuing server certificates. A developer would like to work on both in the same afternoon.

For an MCP tunnel in Claude Enterprise, the tickets have a fixed order. The first is a CA replacement and the second is a certificate option change, and any CA replacement must be finished before the option change starts.

The developer therefore completes the CA replacement and leaves the other ticket untouched until then. After that, the option change can begin: it replaces the running install with a second install that uses the new certificate option.